Tax and private equity were the two parts of KPMG's business where work on AI-native ways of working had already started, according to Todd Lohr, who is KPMG US Vice Chair and Head of Client Technology & Innovation. Asked what the firm was building next, in an interview Anthropic published on November 23, 2026, Lohr pointed to this effort as already underway. The AI that KPMG was using for it was Anthropic's Claude.